Suppose an application in late May 2025 wanted Claude to compute a result by running a Python script. The Claude API had just gained a beta feature for that purpose. It gave Claude a secure, sandboxed environment in which Python code could be run. Anthropic launched it on May 22, 2025 under the name code execution tool.